**What makes Claude Code able to actually do things, when a regular chatbot just gives me text to copy and paste?**

Tools do. In Claude Code, a tool is an action that Claude can take: reading a file, editing code, running a shell command, searching the web, or spawning a subagent. They are the reason Claude Code counts as agentic, since Claude with no tools could only reply in text. Every tool use also sends back a result, and Claude bases its next decision on it. That feedback drives the agentic loop, the cycle of gathering context, acting, and verifying results until the task is done.